# Anatomy of an InvokeModel request to Claude on Amazon Bedrock

A raw cURL call shows where each setting lives on the `bedrock-runtime` endpoint:

```bash
curl https://bedrock-runtime.us-west-2.amazonaws.com/model/global.anthropic.claude-opus-5-6/invoke \
  --aws-sigv4 "aws:amz:us-west-2:bedrock" \
  -u "$AWS_ACCESS_KEY_ID:$AWS_SECRET_ACCESS_KEY" \
  -H "x-amz-security-token: $AWS_SESSION_TOKEN" \
  -H "content-type: application/json" \
  -d '{
    "anthropic_version": "bedrock-2023-05-31",
    "max_tokens": 1024,
    "messages": [{"role": "user", "content": "Hello, world"}]
  }'
```

**The URL path** holds the model ID, between `/model/` and `/invoke`. Its prefix sets the endpoint type. Here `global` asks for dynamic routing, aimed at maximum availability. A prefix named for a geography, such as `jp` (Japan) or `au` (Australia), would select a regional endpoint, with data routing guaranteed through specific geographic regions. Models vary in which types they offer.

**The credentials** are spread over three options. `--aws-sigv4` carries `aws:amz:us-west-2:bedrock`, `-u` carries the access key ID and secret access key, and the `x-amz-security-token` header carries the session token. Set the three environment variables first.

**The body** is JSON with `anthropic_version` set to `bedrock-2023-05-31`, plus `max_tokens` and `messages`.

**Tools** are declared in a `tools` array. An entry of type `computer_toolset_20260801` enables the computer use toolset, and an entry of type `browser_toolset_20260801` enables the browser use toolset. Both are offered through InvokeModel on select models only, and the model list is identical for the two. Confirm that your model is on it before adding either entry.

**The payload size** has a ceiling of 20 MB, set by Bedrock. A one-line greeting is nowhere near it, but a body with many images or a large document might reach 20 MB while still under the token limit.